`resource` is one of the grant values that Keycloak doesn't check, and realm boundaries substitute for it. A realm that accepts workload authorization grants from self-hosted Claude Managed Agents is created for a single deployment's agents and a single MCP server with a single tenant. Any additional MCP server or deployment gets another realm. The danger of sharing is that one MCP server can obtain a token that another one accepts.